`estimated_spend_usd` is the spend column in the **This table** CSV file, which exports the loaded table from the beta **Analytics** page in the Claude for Government tenant admin portal. It holds the same estimate that the other CSV files give in `estimated_spend_usd_before_discounts`. For usage on Anthropic-managed tiers, `estimated_spend_usd` shows 0. The amount is before any discount in the agreement and is not the invoice.